**Python snippet to refresh idle time on all of one agent's idle sessions? Self-hosted Managed Agents.**

With the Python SDK, list the agent's sessions filtered to the `idle` status, and call `update` on each with only the session ID:

```python
client = Anthropic()

for session in client.beta.sessions.list(
    agent_id="agent_local_011CYm1BLqPXpQRk5khsSXrs", statuses=["idle"]
):
    print(session.id, client.beta.sessions.update(session.id).updated_at)
```

Swap in your own agent's ID. An update with no changes resets the session's idle time, and the loop prints each session's ID with its `updated_at` value. Run it as an administrator, from a terminal that points at your self-hosted Claude Managed Agents server. If the agent is paused, wait for its status to reach `paused` and run the loop just before unpausing, so that long-idle sessions don't lose `/workspace` soon afterward.